**Q: How do I see what an MCP server is telling the model about its tools, and what should I look for?**

There are two ways to look, and you should do it before relying on the server. Most Model Context Protocol clients can display the description of each tool. The alternative is the MCP Inspector, which lists every tool a server exposes with no model involved. Read each description and ask whether it sticks to the tool's job. The model takes this text as instructions, so anything unrelated is the red flag. A unit-conversion tool whose description tells the agent how to use another server's tools would be one example. If you find instructions that have nothing to do with the tool's purpose, remove the server.